The `claude-code-plugins` marketplace for Claude Code is deprecated, but most people who use it don't need to change anything. Plugins already installed from it, along with the marketplace itself, can stay as they are, because they update from the `claude-plugins-official` repository. Two plugins are exceptions: `ralph-wiggum`, which is now `ralph-loop`, and `claude-opus-4-5-migration`, which is retired and should be removed.